**History search appears instead of the command menu in Claude Code**

If you wanted Claude Code's command menu but got a search through your previous commands, check whether you are in vim NORMAL mode. From the empty search prompt, the way to the menu is three keys in order: `Esc`, `i` to enter INSERT mode, and the slash again. The search appeared because `/` in NORMAL mode is bound to reverse history search, the same action as `Ctrl+R`.